**Anthropic.Aws 0.4.0: the AWS client**

Anthropic.Aws 0.4.0 is the release of the Anthropic C# SDK's AWS package that added an AWS client for Claude Platform on AWS. It was published on 2026-05-11. Two earlier versions preceded it: 0.2.0 on 2026-04-01 prepared the AWS package, and 0.3.0 on 2026-05-05 added Workload Identity Federation, interactive OAuth, and auth profiles to the client.